**App developer here, not on the infra team. They're reverting our self-hosted Claude Managed Agents server to 0.17.0 tonight and told me to "drop the beta." Which one, and when?**

They mean the `self-hosted-2026-12-01` beta. Releases 0.17.0 and earlier can refuse it, so a client that keeps using it may be refused once the server is back on one of those releases.

Remove the beta from your clients while they're stopped. Coordinate with the infra team so that your client is stopped for the rollback, take `self-hosted-2026-12-01` out during that window, and bring the client back without it. The same applies to any release earlier than 0.17.0.